**Labeled chats that come up a little short**

A market research team labels each Claude conversation with a study code and runs Research often. Their team lead finds the per-study totals lower than expected and some spend under "No tag."

Chat tags on Claude Enterprise, the values users attach to chats outside projects, have known gaps. Part of each Research run's cost isn't tagged, although the chat's own messages still count under its project or tags. Some background work isn't tagged either. If a tag can't be checked in time, the message still sends without it, and that usage can't be tagged later.

For per-study figures she should use the Spend by tag report, since organization and personal data exports may not include chat tags yet.